A logistics firm runs a nightly audit of delayed shipments on the Claude API. For each shipment, the model calls one tool for tracking history and another for the carrier contract, then writes a finding. The developer wants the half-price asynchronous option but sees no place for those lookups to run.

Batch processing requests are single-shot. There is no mid-batch tool loop, meaning no cycle in which the model requests a tool, receives the result and continues.

A tool loop can sometimes be flattened into one batchable request by pre-fetching its inputs up front. Here the firm's code would load the tracking history and contract first, place both in the prompt, and submit one request per shipment. Flattening changes how the model reasons, so the developer should compare the batched audit with the interactive version on an evaluation set before switching.